**Avoiding a generic posture in the ip-legal interview**

The cold-start-interview skill of Anthropic's claude-for-legal ip-legal plugin tells Claude not to write a generic enforcement posture into the practice profile, the document recording the user's IP positions. If a user offers something vague, such as "we send letters when it's a real problem," Claude is to push gently. The skill supplies the wording: "Give me the trigger. When you see an Instagram account using a near-identical mark on unrelated goods, what do you do?"